**Does a permission policy keep the agent's shell commands away from my custom tool?**

*I put a permission policy on a custom tool in Claude Managed Agents, and the tool lives on the same machine as my self-hosted worker. That locks down its credentials, right?*

It doesn't. A permission policy in Claude Managed Agents (beta) decides one thing: whether the model's call to a tool runs. Code on the worker's host can still reach the custom tool's code or credentials directly, and the policy won't stop it. Commands that the agent runs through the `bash` tool count as such code. Anthropic cannot enforce the policy against it in a self-hosted sandbox. If the tool needs the `always_ask` or `auto` policy, serve it from a process that the sandbox is unable to reach.